The sub-keys of Claude Code's `attribution` setting can switch off all attribution without the `false` value. Set `commit` and `pr` to empty strings and `sessionUrl` to `false`. Use this form in a settings file that versions before v2.1.281 also read, since those versions reject `"attribution": false` and skip the user, project, or local file holding it.

```json
{
  "attribution": {
    "commit": "",
    "pr": "",
    "sessionUrl": false
  }
}
```